`vertex::ClientBuilder` is one example of the platform clients in the Anthropic Rust SDK (in beta), which has a client for each cloud platform. Using any of them follows the same pattern: enable the platform's Cargo feature, then import its module from `anthropic::platforms`. For Claude Models on Google Cloud (Google managed), run `cargo add anthropic --features vertex` and write:

```rust
use anthropic::platforms::vertex;

let client = vertex::ClientBuilder::from_env()
    .region("global")
    .project("my-project")
    .build()?;
```